**Error code `slack_channel_set_up_settings_conflict`**

`slack_channel_set_up_settings_conflict` is an error code that the Claude API's beta Remove Slack Channel endpoint can return. That endpoint, `DELETE /v1/organizations/claude_tag/slack_channels/{id}`, removes a Slack channel from Claude Tag. The code is sent with HTTP status 409, and it is found in the response body as the value of `error.details.error_code`.